Claude Fable 5.1 has one exception to its usual parallel tool calling. In coding loops and computer-use loops, it might issue independent tool calls one in each turn. The condition is that the upcoming calls are implied by the task and nobody has explicitly requested them. Custom coding agents, bash-and-editor harnesses and computer use are the settings where this shows up. When a request names several things to fetch, the model usually issues those calls together in a single response.